**Opus with thinking in Claude Code**

Opus with thinking is the model choice that Anthropic's Claude Code team recommends for everything done in Claude Code. The team acknowledges a cost: Opus is a bigger and slower model than Sonnet. Their case for it rests on two strengths. Opus needs less steering from the developer, and it is better at tool use. Together these make Opus almost always faster in the end than a smaller model, in the team's experience.